**Retrieve a Telemetry Destination (Claude API)**

Retrieve a Telemetry Destination is the Claude API endpoint for reading one registered OpenTelemetry destination, identified by `{destination_id}` in the path:

```
GET /v1/organizations/telemetry_destinations/{destination_id}
```

The endpoint reads three things about the destination: its configuration, its state, and its most recent delivery results. The state says whether the destination receives deliveries, and it is either enabled or disabled.